**Locked files and certificate errors in a Windows install of Claude Code**

A locked file, reported as `The process cannot access the file`, is cleared up by emptying the Claude Code downloads folder. A failed TLS handshake or certificate problem, often mentioning `schannel` or `SSL/TLS secure channel`, needs the TLS/SSL connection fixes. In both cases, rerun the install command afterward. These are two of the causes that make the Claude Code Windows install script print `Failed to download binary`, `Failed to get manifest` or `Failed to get latest version`.